At a small publishing company, Ingrid's Java assistant has to use two tool servers: one launched on the same machine and one running on another host. She expects to write separate connection, startup and shutdown code for each.

Spring AI's client for the Model Context Protocol (MCP) already covers this arrangement. It supports multiple clients with multiple transport types, namely `STDIO` and Streamable HTTP. Ingrid can list the local server in the file named by `spring.ai.mcp.client.stdio.servers-configuration` and give the remote one a Streamable HTTP connection URL. The client also integrates with Spring AI's tool execution framework, and it handles client initialization and lifecycle management automatically. One limit applies to both servers: the Java quickstart client uses MCP protocol version 2025-11-25 and does not connect to servers that accept only 2026-07-28.